**Q: I'm new to this template. Does Renewal Watcher come with sample inputs for kicking off a run, and what kinds of runs do they cover?**

It does. The Renewal Watcher managed-agent template in anthropics/claude-for-legal ships with a file called `steering-examples.json`, which holds three example steering events, the messages used to direct the agent's runs. The first example is the one used by the default Monday-morning sweep of the contract repository. The remaining two handle other situations: one covers ad-hoc runs scoped to a counterparty, and the other covers post-signature deviation checks, which look for deviations from the team's playbook after a contract is signed.